Kwame is building a reusable Terraform module for his company's Anthropic workspaces and needs to decide which inputs to expose for geography: where data is stored and where inference may run.

In the Anthropic Terraform provider, the `anthropic_beta_workspace` resource groups these settings under `data_residency`, which has three optional arguments. `allowed_inference_geos` is a List of String naming the permitted inference geos. `default_inference_geo` is a String, the geo applied when a request omits the parameter. `workspace_geo` is a String, the region for workspace data storage. Kwame's module needs one list input and two string inputs. Written out with the values a workspace gets when the block is omitted:

```terraform
data_residency = {
  allowed_inference_geos = ["unrestricted"]
  default_inference_geo  = "global"
  workspace_geo          = "us"
}
```

Removing `data_residency` from the configuration keeps the current value.